Enterprise Search is a plugin listed in the Claude marketplace on claude.com. It searches across all of a company's tools in one place. According to its listing, a person using the plugin can find anything across email, chat, documents and wikis without switching between apps, because a single search covers those tools together rather than one at a time.